Two volunteers at an astronomy club split the setup of a telescope-software helper: one wrote the list of outside servers, the other the list of tools. Merged, the definition is refused. The first volunteer had added a server called `github`, and the second had pointed a toolset at `gh`.

Claude Managed Agents checks both directions for its beta MCP (Model Context Protocol) connector. Each server in `mcp_servers` must be referenced by an `mcp_toolset` in `tools`, and each `mcp_toolset` must reference a declared server. The merged file fails twice: `github` is an unreferenced server and `gh` is a dangling toolset, and the API rejects agent definitions with either one. Changing the toolset's `mcp_server_name` to equal the server's `name` fixes both problems:

```json
{"type": "mcp_toolset", "mcp_server_name": "github"}
```